Marcus, a solutions architect, has spent forty minutes at a whiteboard sketching an agent for his property management firm. The board shows boxes for every tool and helper he might need, and he has not yet run anything. He is working in the Freeform breakout, the build-your-own exercise in Anthropic's agent-sdk-workshop repository, where nothing is pre-selected.

The approach suggested for Freeform is to start minimal instead of designing everything up front. Marcus opens `config.py`, which begins as commented-out stubs and an empty system prompt. He uncomments one tool category (a group of tools, such as `knowledge`), writes a prompt of three sentences, and runs it from the repo root:

```bash
./workshop breakout freeform
```

The remaining boxes on his whiteboard come later, added one at a time with a run after each.